"Where do I even begin?" asks Dmitri, a warehouse supervisor who wants a reusable helper for shift handover notes. He uses Claude in a browser at home and the desktop app at work, and he can't find the starting button in either.

He is looking for the place to start a new plugin, which is a package of skills, commands, and connectors. The route depends on the app:

* **In claude.ai**: go to the your plugins page at claude.ai/customize/plugins/yours, then select **Add**.
* **In the Claude desktop app**: select **Customize** in the sidebar, then **Plugins**. If the sidebar shows **Plugins** instead, select that directly. Then select **Add**.

The **Add** menu offers **Create with Claude** and **Create a plugin**. When neither appears, plugin creation isn't available on the account.